"Make me something from my speaker emails" is the first draft that a trade association's program chair types into Claude. It names neither the details he cares about nor the thing he wants back.

A prompt asking Claude to build a tracker from Gmail should state two things: what information to pull from the inbox and what output to create. With the Gmail integration enabled in the connectors directory and toggled on in the chat bar, he could write:

```
Search my Gmail for speaker confirmations. Extract each speaker's name
and company, confirmed session topic, time preference if mentioned,
A/V needs, travel arrangements if they brought it up, and whether
they've sent their bio and headshot. Build me a spreadsheet tracker.
```

Claude then searches for the confirmations, reads each reply for those specific details and structures the answers into the spreadsheet.